### The per-turn stream of the Python tool runner

The per-turn stream is the object that the Claude API's beta tool runner yields on each iteration when `client.beta.messages.tool_runner(...)` is called with `stream=True` in Python. One stream covers exactly one turn. It is consumed event by event, and its `get_final_message()` method returns the message accumulated for that turn.

```python
runner = client.beta.messages.tool_runner(
    model="claude-opus-5-6",
    max_tokens=64000,
    tools=tools,
    messages=messages,
    stream=True,
)
for stream in runner:
    for event in stream:
        print(event.type)
    message = stream.get_final_message()
```